**What goes in the `multiagent` block of a Claude Managed Agents definition? I've never used it.**

The block is an object with a `type` of `multiagent_20261001` and three optional members: `workflows`, `subagents` and `advisor`. Each member works as a switch, written `{"type": "enabled"}` or `{"type": "disabled"}`. It is a top-level field of the CreateAgent body:

```json
"multiagent": {
  "type": "multiagent_20261001",
  "workflows": { "type": "disabled" },
  "subagents": { "type": "enabled" },
  "advisor": { "type": "disabled" }
}
```

An enabled `advisor` also requires a `model`. If you retrieve an agent that a teammate built earlier, you may see a different type, because an existing agent can still have the older `coordinator` type. Managed Agents is a beta, and its agent endpoints require the header `anthropic-beta: managed-agents-2026-04-01`.